**Q: Our team has a very particular way of formatting presentations. Are Agent Skills only for coding, or could one capture something like that?**

Presentation formatting is a good fit, and Agent Skills are not limited to coding. One of their purposes is giving agents domain expertise: specialized knowledge is captured as reusable instructions and resources. That knowledge can range from legal review processes to data analysis pipelines to presentation formatting. For your case, you would create a skill folder, write the formatting rules as instructions in its `SKILL.md` file, and optionally place a template in the `assets/` directory. The knowledge then lives in a reusable form that an agent can load when the task comes up.